One group of build engineers never picks up anything that Ingrid changes centrally for Claude Code. Her edits to the model list and disabled tools reach other teams, and she has confirmed that these machines list her organization's ID in `forceLoginOrgUUID`.

The difference is a policy helper in those computers' Claude Code managed settings. A computer that uses a policy helper ignores the Enterprise Admin Console, where administrators set the connection and capabilities under **Organization settings > Desktop 3P**. Adding the organization's ID doesn't override this: the console is ignored even with `forceLoginOrgUUID` or `allowedAdminConsoleOrgUUIDs` set.

When Ingrid audits managed settings for conflicts with the console, a policy helper belongs on her checklist. For as long as the build machines use one, changes she makes in the console have no effect on Claude Code there.